Will connecting Claude to FreshBooks let Claude edit records in the account? It will not, because the integration only answers questions and leaves the financial data in place. The marketplace listing states the limit directly: "it answers questions about your business, it doesn't make changes on your behalf." This read-only design is how the FreshBooks connector for Claude works.